# Decision Guide: What Must a Student's Written Explanation Contain?

Anthropic's `k12-lesson-plan-creation` skill sets different writing expectations by grade in its science reference. The common format is Claim-Evidence-Reasoning (CER). Start from the student's grade, then apply the conditions below.

**The student is in grades 3–5.**
- Does the lesson involve investigation? If so, CER writing is required, and this holds for every such lesson.
- Does the response include evidence from the investigation? Without it, the response is incomplete.
- Is there reasoning that links the evidence to a science idea? A response missing that link is also incomplete.
- Has the student named the crosscutting concept (CCC)? An implied concept does not satisfy the skill. The teacher should have the relevant CCC posted and should require students to use it when they write as well as when they discuss.

**The student is in grade 6 or 7.**
- The written, evidence-based explanation follows the CER format.

**The student is in grade 8.**
- Competing explanations are introduced at this grade. The student must address an alternative explanation and rebut it.

**The student is anywhere in grades 6–8.**
- Is the data quantitative? If it is, claims and CERs must use numbers, and qualitative description alone is not enough. The skill lists this among its non-negotiables for the band, stating that quantitative reasoning "is not optional."